**Code review: an organization admin script in TypeScript**

The script under review uses beta organization methods of the Anthropic TypeScript SDK to change Claude Code managed settings and a credential on a Claude Tag bundle. Here `params` stands for request parameters.

```ts
const org = client.beta.organization;

await org.claudeCode.managedSettings.rbacGroups.update(rbacGroupID, { ...params });       // 1
await org.claudeCode.managedSettings.rbacGroupDefault.update(rbacGroupID, { ...params }); // 2
await org.claudeTag.bundles.credentials.update(bundleID, { ...params });                  // 3
```

**Line 1.** The `rbacGroups` resource, which holds settings per RBAC (role-based access control) group, has no `update` method and no `create` method. Its write call is `set(rbacGroupID, { ...params })`, which sends POST /v1/organizations/claude_code/managed_settings/rbac_groups/{rbac_group_id} and returns `BetaClaudeCodeRBACGroupManagedSettings`.

**Line 2.** The method name is right, but the group ID has to go. The RBAC group default lives at /v1/organizations/claude_code/managed_settings/rbac_group_default, a path with no ID in it. Both `update({ ...params })` (POST) and `retrieve({ ...params })` (GET) take parameters only and return `BetaClaudeCodeRBACGroupDefaultManagedSettings`.

**Line 3.** The wrong ID is in the first position. On `claudeTag.bundles.credentials`, the methods `create` and `list` begin with `bundleID`, but `retrieve`, `update` and `delete` begin with `credentialID`. Those three map to GET, POST and DELETE on /v1/organizations/claude_tag/bundles/{bundle_id}/credentials/{credential_id}. The `update` call, like `retrieve`, returns `BetaClaudeTagBundleCredential`, and `delete` returns `BetaClaudeTagDeletedBundleCredential`.

Corrected version:

```ts
await org.claudeCode.managedSettings.rbacGroups.set(rbacGroupID, { ...params });
await org.claudeCode.managedSettings.rbacGroupDefault.update({ ...params });
await org.claudeTag.bundles.credentials.update(credentialID, { ...params });
```